Tomás maintains deployment scripts and wants to keep the deny rule he passed on Claude Code's command line exactly as it is. But his split-pane agent team teammate won't start, and the error says the rule `cannot be handed to a teammate intact`.

He can switch how teammates run. An in-process teammate runs under the lead's live deny rules. The steps, all in the lead session:

1. Run `/config`.
2. Set **Teammate mode** to `in-process`. If the row says `overridden` and already shows `in-process`, cycle through the values until it is back on `in-process`.
3. Ask Claude to start the teammate again.

`/config` saves this choice to his user settings, so later sessions that take `teammateMode` from there will also start teammates in-process.